**Q: I'm new to all this and a bit nervous about tooling. How do I actually get Claude to do something with the Playwright plugin?**

You ask in ordinary language. The Claude marketplace listing for Playwright, Microsoft's browser automation and end-to-end testing MCP server, says to ask Claude to perform browser tasks naturally, and that Claude will then use the appropriate browser automation tools to complete them. Its example prompts include:

- "Navigate to example.com and take a screenshot"
- "Click the Submit button and wait for the confirmation message"
- "Run an end-to-end test that verifies the checkout flow works correctly"

The examples range from short actions on a page to a test of a checkout flow, and none of them names a specific tool.